**Troubleshooting: MCP tunnels in claude.ai appear missing, or look different**

An MCP tunnel lets a Claude Enterprise organization reach a private Model Context Protocol (MCP) server from claude.ai.

*Symptom: Organization settings has no Tunnels page.* Check the plan first, because tunnels in claude.ai need Claude Enterprise. Some compliance configurations also rule them out. Then check your role: **Tunnels** is shown to Owners, meaning members with the Owner or Primary Owner role. If all of that is in order, the organization may not have access yet.

*Symptom: nobody can find a switch to enable tunnels.* None exists in claude.ai. Anthropic turns the feature on separately for each organization. Write to your Anthropic account team and include the organization ID from **Organization settings > Organization and access**.

*Symptom: a tunnel's page has no Connect tokens section.* That is one sign of a research preview tunnel. The other signs are a **Beta** badge or **Beta token** on the page, and any one of them identifies it. Read the guidance on upgrading from research preview before going further.

*Symptom: the Tunnels page is visible, so the team assumes it can upgrade.* Organizations in the claude.ai research preview already have that page, so its presence does not prove access. They must still ask for access before upgrading.

*Symptom: the connector works in claude.ai, but developers want the server from the Messages API.* The Messages API and Claude Managed Agents need their own MCP tunnel, set up separately on Claude Platform.